**Budget countdowns in interactive Claude Sonnet 5.5 sessions**

In sessions where users can send messages while Claude Sonnet 5.5 is mid-turn, a harness shouldn't append its own token or budget countdown after tool results. Text in that position can lead the model to treat the user's genuine message as an injection and ignore it or ask for confirmation. A beta feature supplies a comparable countdown with no observed cases of this problem: task budgets. If the behavior does turn up in a session that has a task budget, removing the budget is the thing to try.